**Design note: the time limit on AWS credential resolution in Claude Code**

Claude Code can obtain AWS credentials from the AWS default credential provider chain on the machine where it runs. A chain can fail outright, but it can also hang. Two hangs are common. A `credential_process` command in the AWS profile may wait for input that it has no way to receive. A container or VM may have an instance metadata service (IMDS) that never replies to the chain's probe.

Before v2.1.207, a stalled chain left the request waiting indefinitely. Later versions stop the resolve after 60 seconds and fail the request. The wording changed as well. Before v2.1.267 the error read `API Error: AWS default-chain credential resolve timed out`, and from that version the phrase appears as the detail after `Could not load AWS credentials ·`.

The error does not surface on the first stall. Claude Code first clears its credential cache and tries again, so a user who sees the message is looking at a chain that has stalled on repeated attempts.

Some chains are slow for a legitimate reason, such as an interactive SSO sign-in with MFA run through a wrapper like `aws-vault`. For those, `CLAUDE_CODE_AWS_CHAIN_RESOLVE_TIMEOUT_MS` raises the 60-second limit. Its unit is milliseconds, so the default corresponds to 60000 and a 90-second limit is 90000. The setting is meant for a sign-in that needs more time. A profile whose `credential_process` command prompts for input it can't receive needs to be fixed.